**Q: Claude's last few edits went the wrong direction. Undo?**

Rewind with checkpoints. In the Claude Code VS Code extension, you undo Claude's file edits by returning your code to an earlier message:

1. Go to the chat panel and find the message you sent before the edits you want to undo.
2. Hover over that message.
3. Click its curved arrow button.
4. Select **Rewind code to here**.

Choose the message carefully, since it needs to be one you sent before the unwanted edits. Rewinding also isn't a complete undo for everything. There are things it can't undo, and things it can overwrite.